**Design note: local stdio MCP servers in Claude Code**

MCP (Model Context Protocol) servers reach Claude Code either as hosted services or as programs on your own machine. A hosted server is reached over a URL. A local stdio server is different: Claude Code starts it as a subprocess. This second type is the one to use when a tool depends on local resources, with a browser, the filesystem and a database socket as typical cases.

The difference shows in how each is registered:

```bash
# Hosted: a transport and a URL
claude mcp add --transport http claude-code-docs https://code.claude.com/docs/mcp

# Local: a command to run
claude mcp add playwright -- npx -y @playwright/mcp@latest
```

The local form omits `--transport` because `stdio` is the default. In place of a URL it supplies a start command, and the `--` separator marks where that command begins. Whatever follows the separator is what Claude Code runs to launch the server.

The Playwright MCP server illustrates the pattern. Its resource is a browser, which Claude can navigate, click and read through the server's tools. There is no account to create. There is a local prerequisite, though: the server runs through `npx`, which makes Node.js 18 or later a requirement.

The browser also comes from the machine. By default Playwright drives the Chrome that is already installed. Choosing another browser is done in the start command, by appending `--browser` and a browser name, such as `--browser firefox`, after `@playwright/mcp@latest`.